**Q: Where does the Claude Code Telegram plugin keep the bot token? And if I also export it in my shell, which value wins?**

The shell value wins. The usual way to supply the token that BotFather issued is a command inside your Claude Code session:

```
/telegram:configure 123456789:AAHfiqksKZ8...
```

That command writes a `TELEGRAM_BOT_TOKEN=...` line to `~/.claude/channels/telegram/.env`. You have two alternatives to running it. You can write that `.env` file by hand, or you can set `TELEGRAM_BOT_TOKEN` in your shell environment. When the variable is present in both places, the one from the shell environment takes precedence over the one in the file.